`anthropic.BetaClearToolUses20250919EditParam` is the Anthropic Go SDK edit that clears old tool results in a Claude API conversation, under the beta `context-management-2025-06-27`. It goes into `ContextManagement.Edits` through the `OfClearToolUses20250919` variant and has the fields `Trigger`, `Keep` and `ClearAtLeast`. The numbers 30000, 3 and 5000 below are example values.

```go
Edits: []anthropic.BetaContextManagementConfigEditUnionParam{
    {OfClearToolUses20250919: &anthropic.BetaClearToolUses20250919EditParam{
        Trigger:      anthropic.BetaClearToolUses20250919EditTriggerUnionParam{OfInputTokens: &anthropic.BetaInputTokensTriggerParam{Value: 30000}},
        Keep:         anthropic.BetaToolUsesKeepParam{Value: 3},
        ClearAtLeast: anthropic.BetaInputTokensClearAtLeastParam{Value: 5000},
    }},
},
```